# Claude for Government settings that depend on the Claude Desktop version

Some settings on the Claude for Government **Config** page name a minimum Claude Desktop version, and earlier versions ignore them. Four behaviors illustrate this.

| Minimum version | Setting | Default |
| - | - | - |
| 1.46388.1 | **Block reads outside workspace folders** | Off |
| 1.52386.0, macOS and Windows | **IPv6 in the sandbox** | Off |
| 6.6395.0 | **Export and import between computers** | Off |
| 6.6395.0 | **Allowed network hosts** limiting the Code tab's preview | **None listed** |

**Block reads outside workspace folders** applies to Code sessions in Claude Desktop. Claude's file tools are stopped from reading anything beyond the session's project folder and any folders listed in **Allowed workspace folders**. How it affects Claude's shell commands varies with the operating system.

With **IPv6 in the sandbox** on, tools in the sandbox can reach IPv6-only hosts over the IPv6 connection the computer already has. **Allowed network hosts**, the list of hostnames that tools may reach, remains in force.

**Export and import between computers** lets members export their Claude Desktop data to a zip file and import it on another computer. That file isn't encrypted. The switch is under **Settings > Config > Product availability** in the admin portal, where an administrator expands the setting, turns it on, and clicks **Save changes**.

The last row is an added effect of a broader setting. In 6.6395.0 or later, pages previewed in the Code tab load content only from `localhost` and the listed hosts as soon as the agency has saved an **Allowed network hosts** list at any level that applies to the member. A saved list with no entries has this effect as well.